String `enum` and `const` values in a structured outputs schema have no guaranteed capitalization on Claude 5.5 and earlier models, including Claude Mythos Preview. Take this schema:

```json
{
  "type": "string",
  "enum": ["Conversation Topic 1", "Conversation Topic 2", "Conversation topic 3"]
}
```

On these models Claude might output `"Conversation Topic 3"` with a capital "T", although that exact string is absent from the enum. The change typically affects the first letter of a word that follows a space. No error is raised, no special `stop_reason` is set, and the response completes normally. JSON outputs and strict tool use are both affected.